# Worked example: plugin reach for September 2026

An administrator wants to know how many members adopted each plugin in September 2026, and who they were. The tool is the Claude API's beta Get Plugin Usage endpoint, called with an API key that has the `read:analytics` scope.

The simplest form of the call, with the optional `anthropic-version` header, is:

```bash
curl https://api.anthropic.com/v1/organizations/analytics/plugins \
    -H 'anthropic-version: 2026-10-21' \
    -H "Authorization: Bearer $ANTHROPIC_API_KEY"
```

Adding `starting_date` (inclusive) and `ending_date` (exclusive) turns on date-range mode:

```bash
curl -G https://api.anthropic.com/v1/organizations/analytics/plugins \
    -d 'starting_date=2026-09-01' \
    -d 'ending_date=2026-10-01' \
    -H 'anthropic-version: 2026-10-21' \
    -H "Authorization: Bearer $ANTHROPIC_API_KEY"
```

Suppose one row in `data` shows an `install_count` of 12 and a `distinct_user_count` of 30. Twelve different members installed the plugin during the month. Thirty different members installed it, invoked it, or both, and any who only installed it are among the thirty. Both numbers are exact distinct counts that the API recomputed over the window, so they are not totals of thirty daily figures. The report should also allow for `install_count` being null.

To see the members themselves, the administrator repeats the request with `-d 'group_by[]=user_id'`. Each `BetaAnalyticsPluginActivity` row now includes `user_id`, a tagged identifier of the form `user_...` that was absent from the ungrouped response.

Grouped results paginate like ungrouped ones. While `next_page` holds an opaque cursor, the administrator passes it as `page` on the following request, and a null value marks the last page.